Gaurav Aziz sends his team's Amazon Bedrock traffic to a base URL that listens on a non-default port. He wants to know exactly what Claude Code puts in the Host header it signs, since that header is covered by the SigV4 signature on each request.

Claude Code 2.1.285 changed this for Bedrock, Mantle and Claude Platform on AWS. When a request goes to a base URL with a non-default port, the port is included in the SigV4-signed Host header.

For Gaurav, that means the signed Host value from 2.1.285 carries both the host name and his custom port. Anything on his side that inspects or expects that header should account for the port being part of it.